At a company building a warehouse inventory assistant on Claude, AWS accounts are locked down: engineers get narrow permissions, and AWS KMS access is limited by IP address. A developer there wants Claude data protected by a company-held key and needs to tell the cloud team what to grant.

The feature is customer-managed encryption keys (CMEK) with AWS KMS, and it has two AWS-side prerequisites. First, the person creating the key must be able to create KMS keys and set their key policies, which means the permissions `kms:CreateKey` and `kms:PutKeyPolicy`. The key policy matters because it is what gives Anthropic's IAM role access to the key. Second, any IP restriction on AWS KMS access must allow Anthropic's outbound IP addresses, so the cloud team needs to add them to its existing rule.